To learn whether a line in the Anthropic SDK for Rust is generated or hand-written, compare the file with the generator's pure output. Find the latest SHA of that output, fetch it, and diff the file against it:

```sh
git log -1 --grep='^Stainless-Generated-From: ' --format='%(trailers:key=Stainless-Generated-From,valueonly)'
git fetch origin <sha>
git diff <sha> -- <path>
```

Whatever exists only in your copy was written by hand, and a line present in the generated commit probably needs its fix in the generator. The method works because generator commits in anthropics/anthropic-sdk-rust, unlike hand-written ones, carry the `Stainless-Generated-From` trailer.